The Intuit Accountant Suite connector for Claude has three tools for bank feed rules and two for transaction imports. Their exact names are:

```
bank_feed_create_rule
bank_feed_list_rules
bank_feed_delete_rule

bank_feed_transaction_import_start
bank_feed_transaction_import_check
```

All five carry the `bank_feed_` prefix. They form part of the tool list of a connector built for accounting and bookkeeping firms that manage QuickBooks client books.